**Q: Minimal code for registering an MCP prompt?**

A prompt is a message template that users pick as a slash command or menu item. In the Model Context Protocol (MCP) TypeScript SDK, call `server.registerPrompt` with a name, an object holding `title`, `description` and `argsSchema`, and a handler that returns `messages`:

```typescript
server.registerPrompt(
  "summarize",
  {
    title: "Summarize document",
    description: "Generate a concise summary of the given text",
    argsSchema: { text: z.string(), max_words: z.string().optional() },
  },
  ({ text, max_words }) => ({
    messages: [{
      role: "user",
      content: { type: "text", text: `Summarize in ${max_words ?? "100"} words:\n\n${text}` },
    }],
  }),
);
```

In Python's fastmcp, decorate a function that returns the message string:

```python
@mcp.prompt
def summarize(text: str, max_words: str = "100") -> str:
    """Generate a concise summary of the given text."""
    return f"Summarize in {max_words} words:\n\n{text}"
```

Both versions are from the `build-mcp-server` skill in the `mcp-server-dev` plugin (anthropics/claude-plugins-official).